**Honest question from someone who uses `execSync` everywhere: is it fine inside a custom tool for my self-hosted worker? It works in my scripts.**

Avoid it there. Custom tools for the self-hosted environment worker in the Anthropic TypeScript SDK (`client.beta.environments.work.worker({ ... })`, which serves managed-agents sessions) must be non-blocking. The worker keeps the work item alive while the session runs, and a `run` function that blocks the event loop can cost the worker that item.

Typical blockers are a CPU-bound loop, `fs.readFileSync` and `execSync`. Await async APIs in place of the synchronous ones, and move CPU-heavy work to a worker thread or a child process so that the event loop stays free.